Keeping one source of truth for an agent that runs on two surfaces is the reason Anthropic built its financial-services templates as deploy manifests that point back to plugins. Analysts can install an agent as a Claude Cowork plugin, while a platform team can run that same agent as a Claude Managed Agent behind the firm's workflow engine. Because each manifest references the matching plugin's canonical system prompt and skills, the two deployments use identical material. These manifests are the directories under `managed-agent-cookbooks` in the `anthropics/financial-services` repository on GitHub.